A lever, in hill-climbing a Claude-powered app on an eval, is any part of the app that a round can change, such as a sentence in the prompt, a tool description or an API parameter. Switching to a different lever entirely is an acceptable proposal, especially in the early rounds. It can be worth a round because it explores where the headroom is, which another wording of the same sentence may not show.